`subscriptions/listen` is the Model Context Protocol (MCP) request that opens a long-lived stream of server-initiated change notifications on Streamable HTTP, revision 2026-07-28. The client POSTs it with a notification filter, and the server's response is a Server-Sent Events (SSE) stream. Only the notification types the client opted in to appear there, such as `notifications/tools/list_changed` and `notifications/resources/updated`. Request-scoped messages like `notifications/progress` and `notifications/message` are not delivered on this stream.